**Decision Guide: pandas or openpyxl, and Which Options to Pass**

Choosing a library is the first of six steps in the workflow of the xlsx skill, which belongs to the `excel-demo` agent in anthropics/claude-agent-sdk-demos. The remaining steps are to create or load the workbook, modify it, save it, recalculate with `python recalc.py output.xlsx`, and verify and fix errors. Recalculation is mandatory if the file uses formulas.

**If the task is data analysis, a bulk operation or a simple export,** the skill considers pandas the best choice. It recommends three options for `pd.read_excel`:

```python
pd.read_excel('file.xlsx', dtype={'id': str})
pd.read_excel('file.xlsx', usecols=['A', 'C', 'E'])
pd.read_excel('file.xlsx', parse_dates=['date_column'])
```

The `dtype` option avoids problems with type inference, `usecols` reads only selected columns of a large file, and `parse_dates` handles date columns properly.

**If the task involves formulas, complex formatting or Excel-specific features,** the skill points to openpyxl. Its cell indices are 1-based, so row=1, column=1 refers to cell A1.

**If the file is large and openpyxl is in use,** pass `read_only=True` when reading or `write_only=True` when writing.

**If calculated values are needed from an existing workbook,** open it this way:

```python
load_workbook('file.xlsx', data_only=True)
```

This option comes with a warning from the skill. When a workbook opened with `data_only=True` is saved, its formulas are replaced with values and are permanently lost.